**Q: Sprint velocity in Canopy is just the story points completed, correct?**

Correct. The Canopy build plan, `prompts/canopy/BUILD_PLAN.md` in Anthropic's archived `riv2025-long-horizon-coding-agent-demo` repository, defines a sprint's `velocity` as a calculated number of story points completed. Story points are the estimation numbers that issues can carry.

The rest of the sprint record is short. Its `status` is one of `future`, `active` or `completed`. A `projectId` and a `name` such as "Sprint 1" are required. The `goal`, which states the sprint objective, is optional, and so are `startDate` and `endDate`. A sprint also has `createdAt` and an optional `completedAt` date.